**Q: I run `/usage` headlessly through the TypeScript Claude Agent SDK and parse the text with regexes. Is there structured data? And why would the plan rows sometimes be missing?**

There is. Version 0.3.273 of the TypeScript Claude Agent SDK added `usage_report` to the assistant message that delivers a headless `/usage` result. Its type is `SDKUsageReport`, and it holds session totals, the plan's usage rows as the server sends them, and extra usage.

Missing rows are explained by a change in version 0.3.277. From that release the report relayed only rows from a live server reply, and none while the usage fetch was failing. The same change made every usage row always carry `severity` and `is_active`, so on 0.3.277 or later you can read both fields on any row you receive.